A craft brewery's keg-inventory agents need to go back to the previous server version, but that version won't accept the upgraded database. The operations manager asks what is left to try and what it will cost.

With self-hosted Claude Managed Agents, an upgrade's database migration can't be reversed. When the old release refuses the migrated database, the rollback method is to restore the database backup. The price is everything written since the backup started. If the brewery's backup began on Monday night and the restore happens on Thursday, the records written in between are lost.

The failed attempt did no harm, since an old release that refuses the database leaves it unchanged. Redeploying the old release, the method that keeps every record, is an option only when that release accepts the migrated database.